**Questions and Answers: Benchmarks and Red Flags in dd-meeting-prep**

**What is dd-meeting-prep?**
It is a skill in the private-equity vertical plugin of anthropics/financial-services, a GitHub repository published by Anthropic. Ahead of due diligence meetings, including management presentations, expert network calls, customer references and advisor sessions, it produces targeted questions, benchmarks to reference and red flags to probe.

**Where do benchmarks and red flags fall in the workflow?**
They are the third and fourth of five steps. Step 1 collects the meeting context and Step 2 generates the question list. Step 3 is Benchmarks & Context, Step 4 is Red Flags to Probe, and Step 5 delivers the output document.

**Which benchmarks does Claude provide?**
For each key topic the skill names four kinds. They are industry growth rates and margin profiles; metrics of comparable companies; data points from the CIM (confidential information memorandum) or data room that warrant follow-up; and discrepancies between different data sources that need clarifying.

**Are comparable company metrics always included?**
No. They carry a condition: a comps analysis, meaning an analysis of comparable companies, has to exist in the session.

**Which red flags does Claude look for?**
Working from what is known about the target, Claude flags specific areas to dig into. The skill lists five:

- Inconsistencies in the CIM or financials
- Customer concentration or churn signals
- Management team gaps or recent departures
- Unusual accounting treatments
- Missing data room items